A handover at a wedding-planning startup leaves the new backend lead with no record of which Claude credentials the departing contractor set up. She wants a Python script that enumerates them all, and a way to edit the ones that need changing.

The API keys resource of the Claude Platform Admin API, `/v1/organizations/api_keys`, fits that job. Its listed operations are `list` and `update`, available on `client.beta.organization.api_keys` in the Python SDK and as `ant beta:organization:api-keys` in the CLI. Creating a key is not among them.

```python
for key in client.beta.organization.api_keys.list():
    print(key)
```

The iterator fetches further pages automatically. On API version `2026-10-21`, the responses no longer include `workspace_id`, and no error says so. She reads `scope` instead: `scope.workspace_id` is the real ID of the key's workspace, and an all-workspaces key has `scope: {"type": "organization"}`.